The ip-clause-review skill in Anthropic's ip-legal plugin states that IP ownership and assignment are the highest-stakes clauses in most agreements, because they are hard to fix later. By its account, failing to get a clean assignment in an employment or consulting agreement surfaces in M&A diligence, in financing and in litigation, sometimes years after signing. It therefore tells Claude that weak or missing assignment language, in a document that should have it, must be flagged loudly at the top of the memo and not buried as one line item among many.